Kwabena sent his director a Claude for Government usage summary on Monday afternoon. On Wednesday the director asked him to confirm a number, and when Kwabena reloaded the same dates, the request count was higher than what he had reported.

This is expected on the **Analytics** page of the tenant admin portal, which is in beta. The figures include today's usage, but they run one to two hours behind, so the most recent activity may not be in them yet. They can also still rise later.

The practical habit for a tenant administrator is to keep the files they report from. Kwabena now clicks **Download CSV** when he prepares a report and saves that file with it, so he can show exactly which figures he quoted even after the page has moved on.